**Tracing one of Claude's statements back to a web page**

After Claude answers a question from an internet search, a user may want to know what backs up a given statement. The response from the Claude API provides both the exact passage Claude relied on and the URL where it was found, so information can be matched to its origin. With the built-in web search tool, this pairing of supporting text and URL is delivered through citations, which arrive as citation blocks.